Because its parent company buys everything through Amazon Bedrock, a ferry-timetable assistant can't call the Claude API directly. The developer wants long passenger chats summarized automatically and fears having to write that logic by hand.

Threshold compaction, in which the API summarizes older context once input tokens reach a threshold, is available there. It is a beta feature, and its status is beta on each platform that offers it:

- Claude API
- Amazon Bedrock
- Amazon Bedrock (bedrock-runtime)
- Claude Platform on AWS
- Claude Models on Google Cloud (Anthropic managed)
- Claude Models on Google Cloud (Google managed)
- Microsoft Foundry

The feature's beta header is `compact-2026-01-12`, and a Messages API request opts in by adding the `compact_20260112` strategy to `context_management.edits`.